A pharmacology postdoc has an access token for an online database and is about to type it into his next message so that Claude can run his queries.

Claude Science, which is in beta and needs a paid Claude plan, has a place to store that API key, and the key should stay out of his messages. He can save a key for any site listed in **Settings > Capabilities > Credentials**. There are two places to enter it:

* In **Settings > Capabilities > Credentials**, for the listed site.
* On the card that appears under Claude's reply.

The site has to be listed in **Credentials** for this to work. If no plugin lists the site, he can't save a key for it.